Before a holiday sale, Ingrid worries about her store's returns agent. The queue will be far longer than usual, and in testing the input tokens kept piling up with every return it handled.

What keeps that growth in check is automatic context compaction, available in the Anthropic Python SDK from version 0.74.1 through the `compaction_control` parameter. When token usage crosses a threshold she configures, the history is replaced by a summary, so input tokens reset after each compaction. The Claude Cookbook tutorial of November 24, 2025 described the result for a ticket queue: input stayed bounded, where it would otherwise accumulate to 100k+ tokens as more tickets were processed.

Ingrid should check her model first. On Opus 4.6 the recommendation is server-side compaction, while the SDK version fits an older model or a different, cheaper model for summarization.